Matter type is one of the questions in the intake interview that the matter-workspace skill runs when a matter is created in the employment-legal plugin of Anthropic's claude-for-legal repository. The skill tells Claude to read the plugin's practice profile for typical categories, and for employment-legal it lists these nine:

```
hire | termination | investigation | leave | accommodation | classification | country expansion | policy project | other
```